**How do I know when Anthropic's ZDR eligibility list has changed?**

*We downloaded the list a while ago and match new customers against that copy. Is it static, or should I be refreshing it?*

Refresh it. Anthropic's eligibility list for zero data retention (ZDR) on Claude Platform gains and loses companies, and every such change produces a new version with its own `elst_` ID. To check for one, send again the first API request you use when downloading the list, and compare the ID with the one you already hold. A different ID means there's a new version. Download the new file and match against it for any end customers (your customers) whose user profiles you haven't yet marked as eligible.